**My summarizer subagent's report reaches the coordinator fine, yet its live pane stays blank the whole time. Is this fixed in the client or in the prompt?**

Fix it in the prompt. In Claude Managed Agents multiagent sessions (beta), only plain assistant text is previewed. A subagent's reply to its coordinator is carried by `agent.thread_message_sent`, which is never previewed. A worker whose only output is that report streams no deltas, even when `event_deltas[]` is set correctly on the right thread's stream.

Tell the subagent to write first and report second, for example:

```
Write your full summary as a plain assistant message in your own thread.
Only after that, report the summary to the coordinator.
```

The plain message is the part that can appear live in your pane.